Anthropic classifies the Claude bash tool, for data handling purposes, as a client-side tool that runs in the developer's own environment. Its HIPAA status is eligible. Its zero data retention status is also eligible, with one qualification: restrictions apply to Covered Models. These statuses apply to the `/v1/messages` endpoint when a request includes the `bash` tool.